**Preparing devices before users connect to SSH hosts from Claude Desktop**

Each host's key should already be on record on a device by the time a user opens an SSH remote session in Claude Desktop. An administrator has two ways to arrange this for the OpenSSH client: hand out the host keys themselves, or distribute a host certificate authority. The preparation matters because, when the device's OpenSSH client makes the connection, hosts are verified by OpenSSH's own host key checking.